**MCP capability declarations: binding promise or only advisory? Who's deciding?**

The Model Context Protocol (MCP) Security Interest Group treats that as an unresolved question. Its agenda lists "Capability declarations: hints or contracts" with the status Open and no champion assigned. The topic is handled jointly with the Tool Annotations Interest Group, and it is the only item on the current list marked as joint. The two groups divide related work this way: the design of the tool annotation model belongs to the Tool Annotations Interest Group, while the Security Interest Group provides security requirements as input to it.